Beatriz is merging a long-running redesign with 140 commits, all written by people on her team. The gate for AI-written code asks for approvals anyway. The same week she wonders what would happen to a pull request if the gate crashed halfway through a run.

Both answers come from the fail-closed design of Agent Approval Check, the GitHub Action in anthropics/claude-code-action. Pull requests with more than 100 commits are treated as agent-authored, because the full commit list can't be verified. Her redesign therefore needs the number of human approvals set in `required_approvals`, `2` by default. As for crashes, any unhandled error makes the action exit non-zero. The required `agent-approval-check` status stays non-success, and the pull request stays blocked rather than slipping through.